The customer OAuth access token in Claude Platform Linked billing (beta) is a credential that comes with every customer you link, and it can bill only that one customer. It is meant for code that you don't fully control and that calls Claude on behalf of a single customer. An agent's sandbox and a single-tenant deployment are typical cases. If that code has a bug or leaks the token, the charges can land only on the customer to whom the token belongs.